**Q: I assumed the Claude data export grabs everything I've saved, so my Personal Finance dashboard and my monthly recaps should both be in there. Correct?**

Only one of the two is covered. Your saved monthly recaps are included in a Claude data export, although there are some exceptions, which the help article "See your monthly recap" explains under "Is my recap in my data export?". Your saved Personal Finance dashboard is a different matter: exports don't include it yet. If you look through your downloaded data and find no dashboard, the export hasn't malfunctioned.